Setting up tests for a Claude-powered workout planner, a developer ticks every extra measurement on offer because he fears that anything left unticked changes how the tests run. His report ends up crowded with numbers he never reads.

In an eval built with `/claude-api build-eval`, those extras are side-channel metrics: per-case measurements such as output length, tool-call count, refusals, cost and latency, which sit beside the quality grade. Selecting them is purely a display choice. The selected ones are stored as `perf_fields` in `_state.json` and become columns in the report's full viewer and in hillclimb's status table. Unselected ones get no column.

For the workout planner, he can pick only the metrics that matter to the product, perhaps output length and latency. The runner records `model` and `usage` regardless of the selection, so `cost_usd` can be added later if he changes his mind.